`agent.thread_context_compacted` reports a compaction in Claude Managed Agents. Compaction there is a beta capability that is always on and reduces a session's conversation history so it fits the context window. Each compaction emits one of these events, so a session that has been compacted three times has produced the event three times.